`src/lib/models.ts` holds the model list for the road trip planner quickstart in anthropics/claude-quickstarts, a chat app built on Claude Managed Agents. Both the model picker and the server's check read from this one list. A request naming a model that isn't in it fails with a 400 and the message `model must be one of: ...`. Adding the model to the list resolves the error.